**Compacting in your own code**

*We want to write our own summaries when a Claude Fable 5.1 conversation gets long. Any way to do that without thinking-block failures?*

One approach to client-side compaction is to discard the entire history and send only two things: a single summary message and the new user turn. Keep nothing else from the old conversation.

It works because of how the Claude API's prefix check operates. The check fails a thinking block (reasoning returned in an earlier assistant turn) when the system prompt, tools or messages ahead of it have changed. After a full replacement, no thinking blocks are left in the request, so there is nothing to fail. Claude Fable 5.1 then reasons from scratch on the compacted conversation.